**Reviewing a teammate's config: what can this sandbox reach?**

*It's for a Claude Managed Agents (beta) cloud environment, Python SDK, and I've never read one before.*

```python
environment = client.beta.environments.create(
    name="report-builder",
    config={
        "type": "cloud",
        "networking": {
            "type": "limited",
            "allowed_hosts": ["api.example.com"],
            "allow_package_managers": True,
        },
    },
)
```

Two groups of destinations are open. The first is `api.example.com`, the one host named in `allowed_hosts`. The second is the set of package manager hosts that `allow_package_managers` switches on: public registries and code hosts such as `pypi.org`, `registry.npmjs.org` and `github.com`, on a list that Anthropic maintains and can change. This shape fits an agent that installs packages and calls one outside service. Note in your review that access is granted by host, so uploads such as `git push` to an allowed host are possible as well.